QuickBooks in Claude answers questions about collections, cash, and performance. A user can ask who is late on an invoice and have a reminder email drafted, or check whether cash is sufficient for payroll and bills. The user can also request profit and loss or cash flow and dig into anything that looks off, for instance by asking "Why did my expenses go up this month?"